Tool supply chain risks affect MCP (Model Context Protocol) servers, API integrations and agent frameworks, according to Anthropic's guide "Zero Trust for AI Agents." The guide gives two examples. The PyTorch dependency confusion attack demonstrated how malicious packages can exfiltrate sensitive data, including SSH keys, during installation. Security researchers have also discovered approximately 100 malicious AI models on major platforms, including models that initiate reverse shell connections when loaded.